Priya administers her company's self-hosted GitHub instance, and while comparing the app that links it to Claude Code against the required list, she notices that one permission and a webhook event are absent. She wonders whether she has to delete the app and start over.

She can keep it. When the GitHub App connecting Claude Code to GitHub Enterprise Server (GHES) lacks any required permission or event, she adds it in the app's settings on the GHES instance. The change does not take effect at once: GitHub asks an owner of each installation to approve the new permissions, and each installation holds on to its old permissions until that approval arrives. If the app is installed in three organizations, Priya needs three approvals. GHES support in Claude Code is available for Team and Enterprise plans.